**What percentage of the input price does a prompt cache hit cost? Just give me the number.**

There is no single number, because Claude prices prompt cache reads by model. Three tiers exist, each a share of that model's base input price:

- **2.5%:** Claude Fable 5.2, Claude Mythos 5.2, Claude Fable 5.1, Claude Mythos 5.1
- **5%:** Claude Opus 5.6, Claude Opus 5.5, Claude Sonnet 5.6, Claude Sonnet 5.5
- **10%:** most other models, including Claude Opus 4.5

Per million tokens, Claude Opus 4.5 charges $0.50 for a cache read on its $5 input price. Applying the percentages elsewhere gives $0.20 for Claude Opus 5.6 (5% of $4) and also $0.20 for Claude Fable 5.2 (2.5% of $8).